`pptxgenjs` is an npm package that the pptx skill in Anthropic's anthropics/skills repository lists among its dependencies. The skill describes it as preinstalled and tells Claude to install it only if this call fails:

```js
require('pptxgenjs')
```

It is the package Claude writes a script for when the skill's task is creating a new deck.